**Q: I came across something called IronFlock in the Claude marketplace. What is it, exactly?**

IronFlock is a connector listed in the Claude marketplace, meaning an add-on that links Claude to an outside system. In this case the outside system is the industrial world: machines, IoT devices, applications running at the edge, and the operational data that all of these produce. Its listing says that it "brings the physical world into Claude" and describes the goal as bringing real-world manufacturing insights into AI workflows. Put simply, someone running connected industrial equipment through IronFlock can add the connector and then work with that equipment and its data in conversation with Claude.